**When the Claude API answers `user_profile_billing_not_authorized`**

`user_profile_billing_not_authorized` is the refusal that follows the end of a Claude Platform OAuth (beta) connection, the link through which an app bills a customer's Claude organization. From that point, the Claude API rejects requests that bill the customer with this error, and the connection's tokens no longer work. One exception concerns tokens: an access token from a connection approved with the deprecated `org:billing_attribution` scope might keep working until it expires.